Choosing one part of Claude Managed Agents (beta) over another makes no difference to a particular data handling status, since it spans every sub-feature. Permission policies are affected, and so is work done through `/v1/environments`, `/v1/sessions` and `/v1/agents`. Setting a strict policy such as `always_ask`, where each tool call waits for approval, leaves the status unchanged: Managed Agents is not eligible for HIPAA.